Nadia's company sells inventory software, and her customers keep asking to use it while they talk to Claude. Some work in a browser, some on their phones, and the engineers live in a terminal. She has been sketching a separate integration for each group.

One build covers them. To bring a product or workflow into Claude, a developer builds a plugin, which is a package that people add once. After adding it, they use it on claude.ai, in the Claude desktop and mobile apps, in Cowork, and in Claude Code.

Nadia should scrap the separate plans and design a single plugin. One caveat applies to the design: Chat, Cowork, and Claude Code each load different parts of a plugin, so she needs to check which features each one supports before she settles on a structure.